**Q: Zoom WebSockets: how long before a connection times out, and how big can a message be?**

The WebSocket guide in the Zoom plugin, part of Anthropic's knowledge-work-plugins repository, gives no fixed number for either. Its connection limits table lists the connection timeout as "Varies (implement keep-alive)", so clients are expected to maintain the connection themselves. The guide's own keep-alive example does this by sending a ping every 30 seconds. For message size, the table says "Check Zoom docs for current limits" and states no value. The one limit in that table with a number is connections per subscription, which is 1.